The Message Batches API, which processes large batches of Claude API messages asynchronously, gained a delete endpoint on December 19, 2024. It also supports prompt caching, the feature that caches and reuses prompt content. On January 10, 2025, Anthropic optimized that prompt caching support in the Message Batches API to improve the cache hit rate.